**Does having zero data retention switched on change anything for Claude API calls made from a web page? I figured `dangerouslyAllowBrowser` overrides all that.**

It overrides nothing at the organization or workspace level. Setting `dangerouslyAllowBrowser` to `true` enables browser support in the Anthropic TypeScript SDK, where it is off by default. Certain organization and workspace settings still block requests that come from a browser, and zero data retention (ZDR) is one of them. A blocked request fails with a 401 error even though the option is `true`.

ZDR is an example rather than the full list, so another setting can produce the same 401. The recommended design avoids browser requests altogether: call the Claude API from your own back end.